**Q: How does skill-creator show me the test prompts before it optimizes my skill's description? Does it build a page of some kind?**

Yes, from an HTML template. The skill-creator skill in Anthropic's claude-plugins-official repository has Claude read `assets/eval_review.html` and replace three placeholders. `__EVAL_DATA_PLACEHOLDER__` becomes the JSON array of eval items, with no quotes around it because it is a JavaScript variable assignment. `__SKILL_NAME_PLACEHOLDER__` becomes the skill's name, and `__SKILL_DESCRIPTION_PLACEHOLDER__` becomes the skill's current description. Claude writes the filled-in file to a temp path such as `/tmp/eval_review_<skill-name>.html` and opens it for your review:

```bash
open /tmp/eval_review_<skill-name>.html
```